Sorting through a downloaded typeface folder, a build engineer finds scripts and manuals beside the font files and asks which of them the license terms cover. The SIL Open Font License 1.1, reproduced in THIRD_PARTY_NOTICES.md in Anthropic's anthropics/skills repository, settles this in its definitions. "Font Software" is the set of files released by the Copyright Holder(s) under the license and clearly marked as such, and it may include source files, build scripts and documentation. The scripts and manuals therefore count if they were released under the license and marked that way. A second term, "Original Version", means the collection of Font Software components as distributed by the Copyright Holder(s). It is the baseline from which the license defines a Modified Version.